`slack_channel_set_up_environment_not_found` is an HTTP 404 error code of the beta Claude Tag API. It occurs when `settings.environment_id` names no Environment within the organization's reach and the request had set the Slack channel up by then. The channel stays set up with every setting unset. In the details, `slack_channel_id` is the identifier of the channel the request set up, starting with `slch_`.

```
BetaSlackChannelSetUpEnvironmentNotFoundErrorDetails
  error_code: "slack_channel_set_up_environment_not_found"
  slack_channel_id: string
```